**Q: I send a message to my Claude Managed Agents session, then connect to the stream, and the first events are missing. What am I doing wrong?**

The order is reversed. Only events that occur after the stream opens are delivered, so open it before sending anything. Events stream over SSE (server-sent events) at:

```
/v1/sessions/:id/events/stream?beta=true
```

To reconnect, open the stream first, then list past events to seed a set of seen IDs, then tail live events while skipping those already seen. History, which can be filtered with `types[]=`, is available at:

```
/v1/sessions/:id/events
```